**`read_api` and the read permissions for GitLab marketplace sync**

The `read_api` scope is what a legacy GitLab access token needs so that claude.ai organization sync can sync a plugin marketplace. A fine-grained token uses three permissions instead: **Project: Read**, **Branch: Read**, and **Repository: Read**. Both token styles also require at least the Reporter role. The token goes into the organization's GitLab configuration, which is in public beta. Having Claude create the webhook for automatic sync takes additional permissions.